**Q: Does the S&P Global sales tear sheet only look backward, or does it flag future events too?**

It flags them. The Sales/BD template of the S&P Global plugin's tear-sheet skill closes Recent News & Developments with upcoming catalysts, meaning events still ahead for the prospect, under a "Coming Up:" label. Examples include upcoming earnings dates, pending divestitures, product launches, investor days and regulatory milestones. Claude is told to pull them from earnings call commentary and from M&A data on pending transactions. The template's reasoning is that such events create natural engagement windows for sales outreach and are often the best reason to reach out, as in its sample line: "I noticed you have your Investor Day coming up in Q2..."